# Troubleshooting Claude API spans and Managed Agents traces

These entries apply to OpenTelemetry tracing for the Claude API (beta). A *destination* is the OTLP/HTTP endpoint, registered in the Console, that receives the spans the API emits.

**I can't add a destination.** Adding one under Settings > Telemetry destinations is restricted to organization admins.

**My endpoint isn't receiving spans.** Check the URL against each rule: HTTPS, port 443, a hostname instead of an IP address, no redirects, and the base URL alone without `/v1/traces`. An internal host won't work, because the API delivers only to public HTTPS hosts. A working destination turns Healthy within about a minute of its first span.

**The destination was disabled.** Three conditions cause this: the endpoint redirects, it resolves to a private IP, or delivery fails for 24 hours in a row.

**The same span shows up twice.** Delivery (OTLP/HTTP protobuf with gzip) is at least once. Use trace ID plus span ID as the deduplication key.

**Turn spans have no messages, although the SDK client's `content_mode` is set.** That client setting doesn't affect API spans. `gen_ai.input.messages` and `gen_ai.output.messages` appear on `anthropic.session.turn` spans when the destination's content mode is Full content.

**`gen_ai.system_instructions` is missing from a later turn.** Under Full content, a thread's first turn carries it. A thread is one agent's conversation within a Managed Agents session.

**A turn is missing from a multi-agent session's trace.** When one turn calls another thread, the called turn nests beneath its caller. A turn triggered by another thread's reply is different: no request started it, so it has no parent and opens a new trace. Search by `anthropic.session.id` to find it.

**`anthropic.sessions.events.stream` never reports OK.** This is expected. Closing an event stream is a cancel, which yields UNSET, and only ERROR signals a problem.